**Which model Claude Code 2.1.207 defaulted to on Bedrock, Vertex and Claude Platform on AWS**

Users who reached Claude Code through Bedrock, through Vertex, or through Claude Platform on AWS got a different default model with the release of July 11, 2026. That release was version 2.1.207, it listed exactly those three platforms for the change, and the model it set as their default was Claude Opus 4.8.